**Getting follow-up on a pull request that already exists**

Tomás maintains a mobile game's backend. Yesterday he opened a pull request by hand on GitHub, and today he would like Claude to look after it while he starts on the next feature. He has no need for a new pull request, only for continued attention on the one that's there.

Claude Code's `/steward` command fits this case. It starts a watch on a pull request that is already open. A watch is the ongoing work that Claude does on a pull request from the user's session. The related command `/ship` is meant for the earlier stage: it opens the pull request, Claude reviews the change, and the watch follows. Since Tomás has already done the opening, he types this at the Claude Code prompt:

```text
/steward
```